A meeting-recap startup sells plans by the hour of transcript. Its price sheet rests on an old measurement of how many tokens an hour of talk used on Claude Haiku 4.5, and the founder wants to reuse that figure for Claude Haiku 5.5.

The figure won't transfer. A tokenizer is what splits text into the tokens that get counted, and Claude Haiku 5.5 uses the newer one shared with Claude 4.7 and later models. Identical text produces approximately 30 percent more tokens than on Claude Haiku 4.5. The exact increase depends on the content, so multiplying by a flat factor gives only a rough guess.

The founder should recount real prompts for Claude Haiku 5.5, rebuild cost estimates from those counts and revisit `max_tokens`. The shape of requests and responses doesn't depend on the tokenizer.